**How provisioned and migrated Claude accounts get linked**

An email match is what connects an account provisioned for a Claude Enterprise workspace with the account migrated from the same person's personal Claude plan during a domain claim. This linking happens when the organization has SCIM enabled. Admins preparing a claim need a provisioning method and should pick just one: running JIT provisioning at the same time as SCIM is advised against, and with both switched on, SCIM is the one that takes precedence.